**The `stable-tools` and `latest-tools` example catalogs**

`stable-tools` is an example `marketplace.json` for the stable release channel of a Claude Code plugin. Users who add it install `code-formatter` from the `stable` branch:

```json
{
  "name": "stable-tools",
  "owner": { "name": "Your Org" },
  "plugins": [
    { "name": "code-formatter", "source": { "source": "github", "repo": "your-org/code-formatter", "ref": "stable" } }
  ]
}
```

Its companion catalog, named `latest-tools`, carries the same plugin entry with `"ref": "latest"`, so its users install from `latest` instead.